Mei teaches a programming course and is writing a small server that lets an assistant read students' source files. She would like a complete sample reply to check her own output against.

The reply she needs is a `ReadResourceResult`, which a Model Context Protocol (MCP) server returns for a `resources/read` request in version 2026-07-28. For a Rust file it looks like this:

```json
{
  "resultType": "complete",
  "contents": [
    {
      "uri": "file:///project/src/main.rs",
      "mimeType": "text/x-rust",
      "text": "fn main() {\n    println!(\"Hello world!\");\n}"
    }
  ],
  "ttlMs": 60000,
  "cacheScope": "private"
}
```

The one item in `contents` gives the file's `uri`, its `mimeType` and the source itself in `text`. A `ttlMs` of 60000 means the client SHOULD treat the result as fresh for 60,000 milliseconds, or one minute. The `cacheScope` of `"private"` limits reuse to the same authorization context. All four top-level fields shown are required.